Setting one permission policy for an entire toolset, instead of tool by tool, is possible in Claude Managed Agents. Choosing `auto` has a consequence for the Python application: calls may be held for approval, and its event-streaming loop needs to reply to them (`deny` if nobody is watching, never a blanket `allow`). The toolset-wide values, including whether tools are enabled, go in the `default_config` field of the `agent_toolset_20260401` entry passed in `tools`.

```python
default_config = {"enabled": True, "permission_policy": {"type": "auto"}}
```